**Q: If I block skill authoring in the Claude Office add-in, people lose the skills we provisioned for them too, don't they? And is there a separate switch for the feedback buttons?**

They keep them. Listing `skills.authoring` in the `disabled_features` manifest key blocks creating, editing and uploading skills: the create and update tools, `/skillify`, `.skill` upload and drag-drop, and the skill editing UI. Running admin-provisioned skills is unaffected.

Feedback has its own slug, `thumbs`, which blocks response feedback, meaning thumbs up, thumbs down and the follow-up prompt. Since `disabled_features` is a comma-separated list, both can go in one value:

```bash
disabled_features='skills.authoring,thumbs'
```